`tool_reference` blocks in a tool result, as used in custom tool search, rule out async handling on the Claude Messages API. With async tools, a call normally gets a `"running"` result first and a final result later, but a call whose result has these blocks can't follow that pattern. Let the tool finish, then answer the call with one final result, a `tool_result` that isn't marked `"running"`. That result has only the `tool_reference` blocks.